`:analytics:usage` and `:analytics:cost` are the suffixes that the `ant` CLI adds to `ant beta:organization` for usage and cost analytics, a beta part of the Claude Admin API. Each takes the verb `list`. The usage command corresponds to `/v1/organizations/analytics/usage`, and the cost command corresponds to `/v1/organizations/analytics/cost`. Console organizations and Claude Enterprise organizations are both served.

```bash
ant beta:organization:analytics:usage list
ant beta:organization:analytics:cost list
```